Reads outside a session's folders and edits to tests are refused for the agents that review and patch a pull request, and a `PreToolUse` hook does the refusing. The riskier calls are reviewed by auto mode, while commands are confined to a jail. Together these three controls restrain the agents in `pr_review_crew`, the Claude Agent SDK recipe "Unblocking code review with the Claude Agent SDK".